An engineering manager likes the incident report that her new agent wrote but wants it laid out differently. In Anthropic's "Ship Your First Managed Agent" workshop she does not edit files by hand. Once a part passes its check, she can ask the coding agent for an optional change, and `AGENTS.md` tells it to make the change in the file named for that part:

- Part 1, `prompts/commander.md`: what the commander is told.
- Part 2, `prompts/investigator.md`: how an investigator is briefed and what it hands back.
- Part 3, `memory-seed/*.md`: what the team already knows.
- Part 4, `skills/postmortem-report/SKILL.md`: what the postmortem must contain and how it should look.

The commander and investigators are the workshop's incident agents. Her layout request belongs to Part 4, so it goes in `skills/postmortem-report/SKILL.md`.